Looking up environments in Claude Managed Agents (beta) can begin from either of two positions. Java code may know the ID and want that one environment, or it may have no ID and want the list. The Anthropic Java SDK has a call for each on `client.beta().environments()`: `list()` serves the second case, and `retrieve(...)` with the ID serves the first.

```java
// No ID at hand
var environments = client.beta().environments().list();

// ID known
var env = client.beta().environments().retrieve(environment.id());
```